**The platform team named our Foundry deployments after teams instead of models. Does that break self-hosted Claude Managed Agents?**

It needs a mapping. Every request to Microsoft Foundry names a deployment, and the server uses the model ID as that name. Where a deployment is called something else, add an entry under `inference.model_id_overrides`, with the Claude API ID on the left and the deployment name on the right:

```yaml
inference:
  provider: foundry
  foundry:
    resource: my-resource
  model_id_overrides:
    claude-opus-5-6: team-a-opus
```

Both sides must refer to the same model, because the server builds each request for the model the agent names. The setting works for other clouds too: `claude-opus-5-6: us.anthropic.claude-opus-5-6` on Amazon Bedrock, and `claude-haiku-4-5: claude-haiku-4-5@20251001` on Google Cloud.